**Q: New to this. When making a Claude Workspace through Google Cloud (the Anthropic-managed setup), where does my project go, and what do I put for location?**

Both values belong in the URL path. In the reference example for the Claude API's Create Workspace endpoint (beta) on Google Cloud, Anthropic managed, the project is supplied through the environment variable `ANTHROPIC_GOOGLE_CLOUD_PROJECT`, and the location segment is `global`:

```
https://claude.googleapis.com/v1/projects/$ANTHROPIC_GOOGLE_CLOUD_PROJECT/locations/global/claudeOrganization/invoke/v1/organizations/workspaces
```

Your shell replaces `$ANTHROPIC_GOOGLE_CLOUD_PROJECT` with the variable's value, so it has to be set before the command runs. It sits directly after `/v1/projects/`. The next piece, `locations/global`, is written out literally in the example and involves no variable. Neither the project nor this location appears in the example's headers or JSON body.